**I'm new to the Claude API's organization endpoints. When I update a member's role, where do I say which person I mean? In the JSON body?**

No, the person is identified in the URL. The beta Update User endpoint, `POST /v1/organizations/users/{user_id}`, has a single path parameter called `user_id`. It is a string holding the ID of the User whose role you want to change. User IDs look like `user_01WxYzAbCdEfGhJkMnPqRsTu`, so a request for that member goes to:

```
POST https://api.anthropic.com/v1/organizations/users/user_01WxYzAbCdEfGhJkMnPqRsTu
```

The request body carries the new `role`, while the path tells the API which member of the organization receives it.